**`cache_control` on the system message in multi-turn Claude prompt caching**

The `cache_control` field appears in two places in the explicit multi-turn prompt caching pattern of the Claude Messages API: on the last block of the latest message, and on the system message. The system marker handles eviction. If the system message goes unused for more than 5 minutes and drops out of the cache, the next request writes it back in. In the Python SDK, the system prompt is passed as a list of text blocks so that it can carry the field:

```python
system=[
    {
        "type": "text",
        "text": "...long system prompt",
        "cache_control": {"type": "ephemeral"},
    }
],
```